**What does /start do in Cowork?**

`/start` is a skill that comes with the Productivity plugin for Claude Cowork. When you run it, Claude reads your calendar, your inbox and your channels, then writes a start-of-day briefing that fits on one page. It's the morning half of a pair: its companion, `/update`, handles the end of the day. For Claude to work directly with those systems, add a connector for each tool you want it to use, such as your calendar, email and chat tool. You control the permissions and access.